# Building a support matrix for a product that runs several Claude models

A product that lets customers pick among Claude models and platforms cannot assume that each Claude API feature works everywhere. A support matrix has one row per model and platform pair and one column per feature. These four columns are a reasonable start.

**Column 1: fast mode.** A simple yes or no is too coarse here. From `https://platform.claude.com/docs/en/build-with-claude/fast-mode.md`, note whether the model is supported, whether it is one of those that need a beta header, and whether the platform offers the feature. Add access, rate limits and the features it can't be combined with.

**Column 2: running without thinking.** The Models API can tell you whether a model runs without thinking. The method is at `https://platform.claude.com/docs/en/build-with-claude/thinking.md`, which also says which models write progress updates and lists the thinking display options with their beta headers and streaming behavior.

**Column 3: mid-conversation system messages.** Appending a system message partway through works on models that accept it. The accepting models are given at `https://platform.claude.com/docs/en/build-with-claude/mid-conversation-system-messages.md`.

**Column 4: per-message effort.** This feature is also built on a system message, sent together with a beta header, and it deserves its own column. Its supported platforms and models are at `https://platform.claude.com/docs/en/build-with-claude/effort-per-message.md`. Attach a footnote for the rules on that page: where the message must be placed, when a change takes effect, how long it holds, and the errors and restrictions.